A release pipeline at an accounting-software vendor builds an in-house Claude Enterprise add-on, and the developer still uploads every build by hand. The plan is for the pipeline to publish builds, promote one to staff, and archive a copy of the files.

The Plugins API handles this with two scopes on an Enterprise Admin API key. `write:plugins` uploads plugins and versions, chooses which version members are served, and changes installation settings. `read:plugins` reads plugins and their settings and downloads plugin files, so the archive step depends on it; the write scope does not cover read endpoints.

One power of `write:plugins` deserves care in a pipeline: it also deletes plugins, and that includes members' personal plugins. Any cleanup step should target exactly the plugins it means to remove. Both scopes have to be selected by the primary owner.